"How the Claude Code team does code review," an Anthropic webinar scheduled for November 18, 2026, was described as a walkthrough of a specific result. By Anthropic's account, the company cut its revert rate by more than 40% even as merged pull requests more than doubled. A revert undoes a change that was already merged. Anthropic's description adds that most of the reading moved to machines, while human attention was focused where the risk is.